**The single Enterprise seat**

The Enterprise seat is the one seat type in the current Claude Enterprise model, and it includes Claude Code, Cowork, Chat and more. An organization that recently signed a new Enterprise contract uses it. The seat fee pays for access and includes no usage, which is billed separately at API rates. Older seat types (Chat, Chat + Claude Code, Standard and Premium) are not offered for new contracts.